**Minimum-version checklist for Claude Code, April 17 to 22, 2026**

Use this list to find the lowest Claude Code release that supplies a needed behavior, then compare it with the output of `claude --version`.

**2.1.113 (April 17, 2026)** is the minimum for people who work from a phone or browser and need either of these:
- `/extra-usage`, which began working from Remote Control (mobile/web) clients.
- `@`-file autocomplete suggestions, which Remote Control clients became able to query.

**2.1.116 (April 20, 2026)** is the minimum for these:
- An agent's frontmatter `hooks:`, which started firing when the agent ran as the main-thread agent via `--agent`.
- Automatic repair of plugin dependencies by `/reload-plugins` and background plugin auto-update, limited to marketplaces that were already added.

**2.1.117 (April 22, 2026)** is the minimum for these:
- An agent's frontmatter `mcpServers`, which began loading for main-thread sessions started with `--agent`.
- Installing missing dependencies by rerunning `plugin install`, which formerly stopped at "already installed".
- Dependency resolution in `claude plugin marketplace add`, which drew on configured marketplaces.

One change in 2.1.117 took effect with no action from the user. For Pro and Max subscribers on Opus 4.6 and Sonnet 4.6, the default effort level moved from `medium` to `high`. Anyone on those plans and models who prefers the earlier level can choose it with `/effort`.

The agent changes split across two versions, which matters when diagnosing a half-working agent. On 2.1.116, an agent started with `--agent` fired its hooks, while loading its MCP servers came only with 2.1.117.